**A chart that stays the size it started**

When an analyst drags the edge of the panel beside the Claude conversation, Kwame's budget chart keeps its original layout and overflows. His code measures the space once, at startup.

The chart is a view of his MCP App, one rendered instance of its UI in Claude. Both the display mode and the size change during a view's life, for example when the user drags the side panel's edge, moves the view to full screen, or narrows the window. The view should lay itself out again on each `hostcontextchanged` event. In TypeScript, the `addEventListener` call requires `@modelcontextprotocol/ext-apps` 1.4.0 or later:

```ts
function layOut() {
  const size = app.getHostContext()?.containerDimensions;
  document.body.classList.toggle("compact", !!size && "width" in size && size.width < 600);
}

app.addEventListener("hostcontextchanged", layOut);
await app.connect();
layOut();
```